An agricultural cooperative's adoption report pulls two kinds of sessions from Anthropic's Compliance API: those run on staff computers and those run in the cloud. Its developer paces both with one counter and wonders why only the cloud side gets throttled early.

The two sides are metered differently. Local session endpoints, for sessions on users' machines, count only against the shared limit of 600 requests per minute for each parent organization. Remote session endpoints, for cloud sessions, count against that shared limit and also against a second request budget keyed to the parent organization.

Sorting adds a third layer. A remote session list request with `order_by=updated_at` that the shared limit lets through also counts against a lower limit for that order. A counter that tracks only the 600 misses both of these extra limits on remote traffic.